The gateway in the Kubernetes tier of the Claude Agent SDK hosting cookbook records in Redis which tenant created each session and checks that record on every subsequent request. A tenant is the caller identified by the request's bearer token. If the demo tenant `alice` creates a session, the same call made with the token for `bob` returns:

```
403 {"detail":"session belongs to another tenant"}
```

A request that carries no token at all returns `401`.